**The skill IDs I've seen from the Claude API look like `skill_01JAbcdefghijklmnopqrstuvw`. Can I validate them with a fixed-length regex before calling Get Skill Version?**

That check would be fragile. In the Claude API's Get Skill Version endpoint, `GET /v1/skills/{skill_id}/versions/{version}`, the `skill_id` path parameter is a string that uniquely identifies the skill, but the format and length of these IDs may change over time. A pattern built around today's prefix or character count could later reject a valid ID. Keep the value as an ordinary string, avoid assuming a particular size when you store it, and pass it into the URL path as you received it.